**Why a Claude Code subagent may have no task list tools**

If a subagent in Claude Code can't create or update tasks, check the main session first. A subagent never has task tracking unless the session that spawned it does. In-process teammates in an agent team get task tracking whenever the session has it. The tools involved are the four Task tools (`TaskCreate`, `TaskGet`, `TaskUpdate`, `TaskList`) or `TodoWrite`. One way to give them to the session is to export a variable before starting Claude Code:

```bash
CLAUDE_CODE_ENABLE_TODO_TOOLS=1 claude
```